A network engineer at a wind-farm maintenance company is reviewing kube-proxy options for a new cluster and sees that the template sets `--masquerade-all`. The cluster will host self-hosted Claude Managed Agents on Kubernetes, with outbound sandbox traffic going through the egress gateway, `cma-egress`, a proxy that swaps credential placeholders for real secrets.

That option deserves attention before launch. The gateway works out which sandbox sent a request from the address of the sandbox's pod. Each pod address therefore has to arrive at the gateway unchanged. The `--masquerade-all` option of kube-proxy rewrites pods' addresses, and it is one example of a network setting that does so. The symptom is a `503` error on every request that passes through the gateway. When that pattern shows up on Kubernetes, address rewriting in the cluster's network is the probable cause and the first thing to check.